**Status memo: eval readiness for a model migration on the Claude API**

To: project lead
Re: what was found, what stays, what gets built

Our summarization app is about to move to a newer Claude model, and the eval has to show whether the change helps. Three pieces already exist: a spreadsheet of test cases, a scoring function that compares each output with an expected one (reference matching), and a script that runs the app over the cases.

**Audit.** I read the cases and audited them together with the runner and the grader before deciding on reuse. Two points could not be inferred from the files, so I put them to the app's owner: are the inputs still representative of real traffic, and were the expected outputs human-written, human-verified, or produced by a model, and if so which one?

**Answers.** The inputs still match traffic. The expected outputs were generated by the incumbent, the model we are migrating away from.

**Consequence.** Reference matching against the incumbent's own outputs rewards imitating it, and the incumbent is one of the models under comparison. The preferred fix is a rubric or a pairwise judge; human-verifying a sample of the expected outputs first is the alternative. This puts the eval in the partly trusted category: inputs kept, grading rebuilt.

**Plan, fixed before any code is written.**
- Reused: the spreadsheet inputs and the existing run script.
- Added: rubric grading, plus a thin adapter so the script emits `results.jsonl` and `traces/`. That output shape is the only contract the report needs, so the script is adapted and stays in place.